**Out of habit I fill in every field on request structs. For a Claude document source in Go, what should `Type` and `MediaType` be set to?**

Leave both unset. When you build a document block with `anthropic.NewDocumentBlock`, the Anthropic Go SDK sets `MediaType` and `Type` on the source automatically. Your code supplies only the content: `Data` for a base64-encoded PDF or for plain text, or `URL` for a PDF at a web address. Each of these is ready to use in a Claude API user message as written:

```go
anthropic.NewDocumentBlock(anthropic.Base64PDFSourceParam{Data: b64})
anthropic.NewDocumentBlock(anthropic.PlainTextSourceParam{Data: "..."})
```

In the first line, `b64` is the string returned by `base64.StdEncoding.EncodeToString(pdfBytes)`.